**Q: The Models API shows code execution in two places under `capabilities`. Why two, and which one tells me the tool will be accepted?**

The two values answer different questions. To learn whether a Claude model accepts the code execution tool before you send a request, read `capabilities.server_tools.code_execution.supported`. Don't use the top-level `capabilities.code_execution` value for that check. It reports whether code running in the tool can call your request's other tools, as in programmatic tool calling. Claude Haiku 4.5 shows why the distinction matters: it accepts all three current code execution tool versions, yet programmatic tool calling isn't available on it. Accepting the tool and supporting tool calls from sandbox code are separate capabilities.